The team behind a newsroom's archive search tool set up its Claude Enterprise MCP tunnel long ago. Something now needs fixing, and the developer on call can't tell whether the current setup repair instructions fit this older install.

The first check is whether the tunnel is a research preview tunnel. Its page in claude.ai gives that away in any one of three ways: it shows a **Beta** badge, it shows a **Beta token**, or it has no **Connect tokens** section.

If one of those signs is present, the release number decides what happens next. The Claude Enterprise setup repair instructions apply to a research preview tunnel only on release 3.0.0 or later. On an earlier release, the developer doesn't use them. He follows the procedure for upgrading from research preview, or he contacts his Anthropic account team.